**Reference and Identifier data types in the fhir-developer skill**

The fhir-developer skill in Anthropic's Claude for Healthcare plugin shows patterns for two FHIR data types, Reference and Identifier. A Reference has a `reference` field written as `ResourceType/id` and a `display` field:

```json
{"reference": "Patient/123", "display": "John Smith"}
```

An Identifier has a `system` URL and a `value`:

```json
{"system": "http://hospital.example.org/mrn", "value": "12345"}
```

Each pattern has exactly these two fields in the skill's examples.